# How to name, resume and fork sessions in Claude Code

Claude Code is Anthropic's agentic coding tool for the terminal. These steps use session features that arrived between versions 2.0.64 and 2.0.73.

**1. Name the session.** Version 2.0.64 introduced named sessions. Use the `/rename` command to give a session a name.

**2. Resume it by name.** There are two routes. Inside the REPL, Claude Code's interactive prompt, type:

```
/resume <name>
```

From the terminal, run:

```bash
claude --resume <name>
```

**3. Choose the ID of a fork.** Version 2.0.73 added custom session IDs for forked sessions. The `--session-id` flag has to be combined with `--fork-session` and with one of `--resume` or `--continue`:

```bash
claude --continue --fork-session --session-id <id>
```

**4. Let work run asynchronously.** As of 2.0.64, agents and bash commands could run asynchronously and send messages that wake up the main agent. That release also retired two tools, AgentOutputTool and BashOutputTool, in favor of a single TaskOutputTool, and it made auto-compacting instant.

**5. Track the context window.** The status line input is the data that Claude Code supplies to the status line. Version 2.0.65 put context window information into that input. Version 2.0.70 extended it with a `current_usage` field, which enables an accurate calculation of the context window percentage.